**`"$ref": "#"` as a test trigger**

`"$ref": "#"` makes the required `next` property below refer back to the whole schema, so each object must hold another and no JSON can match. Sent to the Claude API as a raw JSON schema with a short prompt, to a model that returns the stop reason (it exists on models later than Claude 5.5), it produces `schema_enforcement_failed`. Recursive schemas aren't supported in structured outputs. The API accepts this one, but use it for this test only.

```json
{
  "type": "object",
  "properties": {
    "next": { "$ref": "#" }
  },
  "required": ["next"],
  "additionalProperties": false
}
```